**We route between Haiku, Sonnet and Opus. Need a caching allowlist?**

*Our gateway picks a Claude model per request, and I'm wondering whether to gate `cache_control` by model name.*

For active Claude models, no. Prompt caching is supported on all of them, in both forms: automatic caching (one top-level `cache_control` field) and explicit cache breakpoints (`cache_control` placed on individual content blocks). A router that switches among Claude Haiku 4.5, Claude Sonnet 5.6 and Claude Opus 5.6 can use either form on each.

If you gate anything, gate on platform. Amazon Bedrock (`bedrock-runtime`) answers a top-level `cache_control` field with a 400 error, so requests there need explicit breakpoints. The price of a cache read also differs by model, which matters for cost tracking.